**tsconfig.json template in the mcp-builder guide**

The tsconfig.json template in the mcp-builder skill's Node/TypeScript MCP guide (Anthropic's anthropics/skills repository) configures the TypeScript compiler for a server on v1 of `@modelcontextprotocol/sdk`. The guide is only for projects that already depend on v1. The template compiles from `./src` to `./dist` with strict mode enabled:

```json
{
  "compilerOptions": {
    "target": "ES2022",
    "module": "Node16",
    "moduleResolution": "Node16",
    "lib": ["ES2022"],
    "outDir": "./dist",
    "rootDir": "./src",
    "strict": true,
    "esModuleInterop": true,
    "skipLibCheck": true,
    "forceConsistentCasingInFileNames": true,
    "declaration": true,
    "declarationMap": true,
    "sourceMap": true,
    "allowSyntheticDefaultImports": true
  },
  "include": ["src/**/*"],
  "exclude": ["node_modules", "dist"]
}
```